**`--strict` (MCP Inspector CLI)**

`--strict` works with `--method tools/list` in the Model Context Protocol (MCP) Inspector CLI and turns the tool-schema portability check into a gate. Each problem is reported in full on stderr with its path, the issue and a suggested fix, and the run exits `6` if any problem is error-severity. Omit the flag and `tools/list` prints only a one-line count. Under `--format json`, findings are folded into the output as `schemaFindings`. Below, `<server>` stands for the server target and its selection flags.

```bash
mcp-inspector --cli <server> --method tools/list --strict > /dev/null
```